# Reading two Python requests side by side

The two calls below use the Anthropic Python SDK. The first runs extended thinking, with a budget chosen by the developer, on Claude Opus 4.6:

```python
client = anthropic.Anthropic()

client.messages.create(
    model="claude-opus-4-6",
    max_tokens=16000,
    thinking={"type": "enabled", "budget_tokens": 10000},
    messages=[{"role": "user", "content": "..."}],
)
```

The second runs adaptive thinking, where Claude determines how much to think, on Claude Opus 5.6:

```python
client = anthropic.Anthropic()

client.messages.create(
    model="claude-opus-5-6",
    max_tokens=16000,
    thinking={"type": "adaptive"},
    output_config={"effort": "high"},
    messages=[{"role": "user", "content": "..."}],
)
```

Each argument tells part of the story.

- **`model`** moves from `claude-opus-4-6` to `claude-opus-5-6`. Claude Opus 4.6 also supports adaptive thinking, so the upgrade is a separate choice made in the same edit. The opposite pairing fails: `budget_tokens` returns a 400 error on Claude 4.7 and later models.
- **`thinking`** becomes `{"type": "adaptive"}` and loses `budget_tokens` entirely. On models where thinking is always on or on by default, the argument can be dropped. Claude 5 and later models think when it is omitted, while Claude Opus 4.6 does not.
- **`output_config`** is new and holds `effort`, the control for thinking depth. The value `"high"` is an example and was not derived from 10000.
- **`max_tokens`** is 16000 in both calls. It has to hold the thinking plus the response text. A response that finishes with `stop_reason: "max_tokens"` calls for a higher limit or a lower effort level.
- **`messages`** is unchanged.